Sofia is writing the React page for a book club's video meetups. She wonders where the video engine should be started when the page opens, and how to shut it down when a reader navigates away.

In the Zoom plugin for Claude, from Anthropic's knowledge-work-plugins repository, the Next.js App Router client component does both inside one `useEffect`. It imports the Zoom Video SDK from `@zoom/videosdk`:

```tsx
'use client';

import ZoomVideo, { VideoClient, Stream, VideoQuality } from '@zoom/videosdk';

// inside the component
useEffect(() => {
  const init = async () => {
    const zmClient = ZoomVideo.createClient();
    await zmClient.init('en-US', 'Global', { patchJsMedia: true });
    setClient(zmClient);
  };
  init();

  return () => {
    ZoomVideo.destroyClient();
  };
}, []);
```

`ZoomVideo.createClient()` makes the client, and `init` is awaited with `'en-US'`, `'Global'` and `{ patchJsMedia: true }`. The function that the effect returns is its cleanup, and it calls `ZoomVideo.destroyClient()`.